**The Claude Code User role in the Claude Console**

Claude Code User is a role in the Claude Console, one of six in its role-based access system. It grants three things. The holder can use both the playground and Claude Code, can access the Claude Code workspace in the organization, and can view MCP tunnels.